**Agent Sandbox API `v1beta1` on GKE**

`v1beta1` is the Agent Sandbox API version that every `cma-sandboxes` Helm release, which holds the self-hosted sandboxes of one Claude Managed Agents environment, must use before its cluster reaches GKE 1.37.2-gke.1325000. That GKE version removes the older `v1alpha1`. GKE 1.35 serves only `v1alpha1`, and from 1.36.3-gke.1767000 GKE serves both versions. To list what a given cluster serves, run:

```sh
kubectl api-versions | grep agents.x-k8s.io
```